**Finding accepted tool types from a failed request**

A Claude API request that includes an Anthropic-defined tool type unsupported by its model gets back a list of valid alternatives in the error text. Look for the words `Did you mean one of`; the accepted types follow them. The response has status 400, and its message contains `does not support tool types`. Computer use tool versions trigger it, and so does any other tool type defined by Anthropic that the model lacks support for.